A product developer at a gardening supplies shop notices that the shop's support agent has begun giving different advice about repotting. She did not change its prompt. She wants to see, somewhere she can browse, what the agent picked up and when it happened.

For agents using memory in Claude Managed Agents, the place to look is the Claude Console. Memory updates surface there as session events, so a change to what an agent remembers shows up among the events of a session. Anthropic says this lets developers trace what an agent learned and where it came from. The developer would open the Console and look through the session events for the update about repotting. A detailed audit log also tracks all changes by agent and session. Anthropic released memory for Managed Agents in public beta.